**I switched `thinking.type` halfway through a long Claude conversation to save money, but input costs didn't drop the way I hoped. Why?**

Two effects work against you on the Claude Messages API. Changing `thinking.type`, the field that turns Claude's up-front reasoning off, makes your cached messages miss the cache. In addition, thinking blocks kept from earlier turns stay in the conversation and are still billed as input, even though thinking is now off.

Timing matters as well. Make the change between turns, and leave the value alone during a tool loop, while Claude is still calling tools and receiving results. Weigh the cache miss and the retained blocks before you switch late in a conversation.